The S&P Global tear-sheet skill (anthropics/financial-services) sets Arial as its default font and gives sizes in half-points for docx-js, the JavaScript library that builds the Word file. The company name is 18pt bold (size 36), section headers 11pt bold (size 22), body text 9pt (size 18), table text 8.5pt (size 17) and the footer 7pt italic (size 14). Each reference file's Formatting Notes specify per-template overrides. Pages are US Letter portrait with 0.75-inch margins, which is 1080 DXA on all sides.